**Claude can't run Claude Science code on an SSH machine**

After you connect a machine to Claude Science over SSH, Claude may be unable to run Claude Science code on it. There are two steps to try, in order. Start by updating the Claude desktop app. Should the problem remain after updating, also enable the setting called **Let Claude Science run code on this computer**. Enabling it doesn't move the work to your own computer: the connected machine is still where the code executes.